**I moved a claude.ai chat into a project and now it's gone from my chats list. How do I restore it?**

The original chat is under **Archived** in your chats list. You can delete it there, but you can't unarchive it.

When you use **Move to project** on a chat, a new thread in the Claude Code project starts from a copy that includes the chat's messages and files, and the original gets archived. The work continues in that thread. The archived chat is deleted automatically, 14 days after the move at the earliest (some originals aren't), and you can't stop that deletion. **Move to project** is on Pro, Max, Ultra, and Team plans with Projects, a public beta, and not on Enterprise.